`claude_insights_resource_access_updated` is an activity type in the Claude Compliance API feed, which is read with `GET /v1/compliance/activities`. It records a change to a member's delegated scope for Smart Reports, which are aggregate analyses of an organization's usage. The delegated scope is the set of directory groups, or the values of one directory attribute, that the member may run reports on. The required `account_id` field names the member whose scope changed.

```json
{
  "type": "claude_insights_resource_access_updated",
  "account_id": "user_01HX..."
}
```

The fragment omits the activity's other fields, including `actor`.